"Does my setup even reach Claude?" asks a developer starting on a wedding seating-chart app. She has installed `ant`, Anthropic's CLI for the Claude API, and authenticated it. What she wants now is the smallest possible test.

A short call to the Messages API answers the question:

```bash
ant messages create \
  --model claude-opus-5-6 \
  --max-tokens 1024 \
  --message '{role: user, content: "Hello, Claude"}'
```

The `--message` flag carries the message's role and its content. What prints is the full API response object, with the reply text inside `content`:

```json
{
  "model": "claude-opus-5-6",
  "id": "msg_01YMmR5XodC5nTqMxLZMKaq6",
  "type": "message",
  "role": "assistant",
  "content": [
    {
      "type": "text",
      "text": "Hello! How are you doing today? Is there something I can help you with?"
    }
  ],
  "stop_reason": "end_turn",
  "usage": { "input_tokens": 27, "output_tokens": 20 /*, ... */ }
}
```

Around the reply she also sees `id`, `model`, `type`, `role`, `stop_reason` and `usage`, which reports input and output token counts.